A genomics lab's assistant, built on the Claude Messages API, has a tool that submits a sequence alignment job to a compute cluster. The job takes several minutes, and the researcher stares at a frozen chat because the application holds the tool result back until the job ends.

Async tools on the Messages API remove that pause. The application answers the slow call right away with a `tool_result` block whose `status` is `"running"`, and Claude keeps working. The real result follows later, when it's ready, as another `tool_result` for the same call. The wait tool also has to be declared in `tools`.

The immediate answer:

```json
{ "type": "tool_result", "tool_use_id": "toolu_01", "content": "Alignment job submitted. Still running.", "status": "running" }
```

The outcome, in a later `user` message:

```json
{ "type": "tool_result", "tool_use_id": "toolu_01", "content": "Alignment finished: 3 samples need review." }
```